**I still send `user-profiles-2026-09-04` on my Claude API calls because I assumed a beta header only adds features. Any harm in leaving it?**

Yes, it hides the enforcement data. Consider a request with this header:

```
anthropic-beta: user-profiles-2026-09-04
```

The response leaves out two user profile fields: `enforcement_actions`, which lists the open restrictions and bans, and `enforcement_status`, which summarizes them. If that request lists profiles with the `enforcement_status[]` filter, it returns a `400`. Any earlier user profiles beta in the header has the same effect.

To get the fields, remove that beta from your requests. This matters for a handler built for user profile events from organization webhooks (beta; delivery of those events isn't live), since it reads these fields after retrieving a profile.